To cover several stocks, a head of research agent can staff one filing analyst for each ticker, using a custom tool that the application's server carries out. The analysts hand work to specialist sub-agents, an outcome rubric grades them, and their findings go into one shared memory store. This is the design of the Research Desk, a Claude Managed Agents workshop in Anthropic's anthropics/cwc-workshops repository, where the user talks to the head of research by chat. It is a Next.js + TypeScript app, and Python appears only as the `edgartools` package, run in the agents' sandbox.